Every question to a board-game rules helper is sent to Claude Opus 4.7 with the same thick rulebook attached. The developer pays full input price for that identical text again and again.

Prompt caching fits here: repeated content is written to a cache and later read back at a lower rate. For Claude Opus 4.7, the prices per million tokens (MTok) are:

| Operation | Price |
| :-- | :-- |
| 5-minute cache write | $6.25 / MTok |
| 1-hour cache write | $10 / MTok |
| Cache read | $0.50 / MTok |

A read is 10% of this model's $5 base input price, a ratio that differs on some other models. For a 100k-token rulebook, a 5-minute write costs $0.625 and each read costs $0.05, against $0.50 uncached.